Samir is piloting Claude at an arts education nonprofit. So far, feedback reaches him only through hallway remarks, and he has nothing to compare later results against.

Three tips from the Activation phase of the Claude for nonprofits admin guide close those gaps. Activation is the second of four phases and centers on first users and early wins. For ongoing discussion, the guide suggests launching Slack or Teams channels. For capturing lessons learned, it suggests hosting 30-day retrospectives. For tracking progress and use cases, it suggests sending baseline surveys.

Samir launches a Slack channel so that hallway comments have a home. He sends a baseline survey to pilot users now, which gives him a starting point for tracking progress. He also puts a retrospective on the calendar at the 30-day mark to record what the group learned.